Suppose every Owner and Admin of a Claude organization is locked out, for instance because the single sign-on (SSO) certificate expired while **Require SSO** was on, so nobody can sign in to fix the settings. On Team plans, Enterprise plans and Claude Console organizations, the way back in depends on who writes: the message needs to come from an Owner's or Primary Owner's email address, and it goes to Anthropic Support.